**Zoom error code 4700**

Error code 4700 is listed as a common error in the Zoom Plugin's API Architecture reference. The Zoom REST API returns it when a request puts a `userId` in the path while using a user-level OAuth token:

```json
{
  "code": 4700,
  "message": "Invalid access token, does not contain scopes."
}
```

The fix that the reference gives is to replace the `userId` with `me`, the keyword that resolves to the authenticated user in user-level OAuth apps.